New capabilities keep arriving for developers because the ecosystem of MCP servers is growing: that was Anthropic's claim on June 18, 2025. MCP servers expose tools and resources from third-party services, and the remote kind is maintained by vendors. The claim rested on a broad statement of compatibility, since Anthropic said that a user can integrate any remote MCP server with Claude Code.